**Which events should toggle my "Claude is typing" indicator?**

Hi all! I'm building a little chat front end on the Claude API, with a Python back end. The indicator should switch on once per reply and off once per reply. I hooked it to `content_block_stop`, but that seems to be about blocks, not the whole reply.

**Answer:** Use the pair of events that bracket the message. `message_start` fires once at the beginning of the stream and contains message metadata. `message_stop` fires once at the end and signals that the message is complete. `content_block_stop` only says that one block has finished.

```python
with client.messages.stream(
    model="claude-opus-5-6",
    max_tokens=64000,
    messages=[{"role": "user", "content": "Hello"}]
) as stream:
    for event in stream:
        if event.type == "message_start":
            print("[typing]")
        elif event.type == "message_stop":
            print("[done]")
```